A data engineer, Hannah, logs JSON objects from many services into one stream and sorts them by a label inside each object. She has added a call that checks which organization her Anthropic key belongs to, and she wonders whether she must handle several possible labels for that reply.

Only one value can appear. Her call goes to the Claude API's Get Current Organization endpoint, `GET /v1/organizations/me`, which returns an `OrganizationInfo` object. Its `type` field states the object type, and for organizations that is always the string `"organization"`. The field's default is `organization` as well.

```json
{
  "id": "12345678-1234-5678-1234-567812345678",
  "name": "Organization Name",
  "type": "organization"
}
```

Hannah's routing rule can match on `type` equal to `"organization"` and then read the other two fields, `id` and `name`.